An engineer at a game studio is connecting Claude to an internal build tracker. While cleaning up, she revokes the only certificate authority listed for the connection, and afterward Claude's requests stop arriving.

The explanation lies in how an MCP tunnel in Claude Enterprise establishes trust. The tunnel carries a TLS session from Anthropic to the studio's proxy. In that session, Anthropic checks the proxy's server certificate against the tunnel's certificate authority (CA) certificates, counting only those that are neither revoked nor expired. A tunnel with no CA certificate gets no connection from Anthropic at all.

To restore service, the tunnel needs an unrevoked, unexpired CA certificate against which the proxy's server certificate verifies. The engineer doesn't hand over any private keys for this: the CA's private key and the server certificate's private key both stay with the studio.